**Which Sonnet versions can continue a paused turn on Microsoft Foundry (hosted on Anthropic)?**

Claude Sonnet 5, 5.5 and 5.6 all can, in beta on the Messages API. So can Claude Opus 4.8, 5, 5.5 and 5.6, Claude Haiku 5.5, Claude Fable 5, 5.1 and 5.2, and Claude Mythos 5, 5.1 and 5.2. An identical set of models is supported on the Claude API and on Claude Models on Google Cloud, whether Google managed or Anthropic managed. The capability is called Resumable Messages, and it needs the `resumption-2026-10-08` beta header.